A call to `$client->beta->agents->create()` is where the minimal Claude Managed Agents flow in PHP (SDK 1.0.0+) states the name, model, system prompt and tools, once. The result is a reusable, versioned agent. The session call afterward merely points at that agent and at an environment. In production the create call belongs in setup, not in the request path. Here `$toolset` is a `BetaManagedAgentsAgentToolset20260401Params` object and `$environment` is an existing environment.

```php
$agent = $client->beta->agents->create(
    name: 'Coding Assistant',
    model: 'claude-opus-5-6',
    system: 'You are a helpful coding assistant.',
    tools: [$toolset],
);

$session = $client->beta->sessions->create(
    agent: ['type' => 'agent', 'id' => $agent->id, 'version' => $agent->version],
    environmentID: $environment->id,
    asyncTools: ['type' => 'enabled'],
    title: 'Quickstart session',
);
```